Analyzing customer feedback, developing a product roadmap and automating product ops are the three jobs that one Claude marketplace listing puts at the head of its description. All three are meant to be done with Claude, working on data held in a product management platform where teams capture feedback, plan features and write specs. The listing is the Productboard connector.